**Two metadata entries that announce support**

Ravi maintains the service that issues access tokens for his company's Model Context Protocol (MCP) server. He has finished the code that accepts grants from customers' corporate login systems, yet nothing the service publishes about itself says so.

The MCP Enterprise-Managed Authorization extension has an MCP Authorization Server advertise support in its metadata. Ravi adds two values, each to a different field:

```json
{
  "authorization_grant_profiles_supported": [
    "urn:ietf:params:oauth:grant-profile:id-jag"
  ],
  "grant_types_supported": [
    "urn:ietf:params:oauth:grant-type:jwt-bearer"
  ]
}
```

The first value refers to the ID-JAG (Identity Assertion JWT Authorization Grant), the token that an enterprise identity provider issues to the MCP client. The second is the grant that the client uses to exchange an ID-JAG for an access token at the authorization server's token endpoint. Both are additions to his existing metadata.